**Why Claude's review skipped formatting and test coverage**

A GitHub pull request with inconsistent formatting or absent tests may draw no comment from Claude, because the out-of-the-box target is correctness: bugs that would break production. To widen the scope, put guidance files in the repository. The two that are read are `CLAUDE.md` and `REVIEW.md`, and both add to the default checks. This is how Code Review for Claude Code behaves for Team and Enterprise organizations, provided zero data retention is off.